**Where prefilled requests end up in a replay report**

Claude Fable 5.2 returns a 400 for a request that ends with an assistant prefill, and it does so before examining any `thinking` block for a preserved-thinking mismatch. When traffic captured on an older model is replayed to count such mismatches, a prefilled request shows up in the line labeled "not evaluated". The prefill is still there because the tool doing the replay performs no conversion on it: the probe script `drop_block_probe.py`.